**Q: Zacks Data plugin for Claude: which tools?**

Four tools appear on the Zacks Data listing in the Claude marketplace:

- `get_balance_sheet`
- `get_cash_flow`
- `get_company_snapshot`
- `get_income_statement`

Three of the names refer to financial statements (the balance sheet, cash flow and the income statement), while `get_company_snapshot` refers to a snapshot of a company. Zacks Data is the plugin that brings financial data from Zacks Investment Research into an AI chat. Its listing describes the server involved, Zacks Connect AI, as a Model Context Protocol (MCP) server for Claude, ChatGPT, Cursor and other MCP-compatible agents.